**Why Claude Tag traffic can have two origins**

An organization may see some Claude Tag requests arriving at its services from its own network while others still originate at Anthropic. This split occurs when sessions run behind a self-hosted Agent Proxy. Whatever the proxy forwards carries the organization's network as its origin, but GitHub traffic relayed by the proxy is among the requests that keep coming from Anthropic's network.